An operations analyst at a wealth firm sees a lookup come back with no holdings, just a status and a list of family names, and wants to understand why it stopped. The status is `IDENTITY MISMATCH`, defined in the rules for CAISey, CAIS's assistant, in Anthropic's Claude for Financial Advisors plugin (`providers/cais/ask-caisey.md`).

When CAISey lists households and asks which is meant, Claude compares them with the household it was handed. If none matches, or more than one does, Claude is told to ask nothing more and return `IDENTITY MISMATCH` with every household CAISey listed. A read replies once in a thread and never twice, so if CAISey asks again after the reply, the result is also `IDENTITY MISMATCH` with what it listed. Claude also names each other listed household in `notes`, as CAISey wrote it:

```
CAISey also listed: Isabel R. Vasquez.
```